Media auto-play, camera access, microphone access, screen capture and location services are the five capabilities that an agent page has to grant when it embeds Zoom's hosted portal for cobrowse sessions. Agents in the Zoom Cobrowse SDK connect through an iframe, and the Zoom plugin's get-started guide (anthropics/knowledge-work-plugins) treats all five grants as required. They go into a single iframe attribute named `allow`, separated by semicolons:

```html
allow="autoplay *; camera *; microphone *; display-capture *; geolocation *;"
```

Here `display-capture *` is the entry for screen capture and `geolocation *` is the entry for location services.